Email, social listening, SEO (search engine optimization) and content, and paid advertising each have a named agent in one Claude marketing connector: Angela, Kai, Sam and Paul, in that order. Routing requests to these four is described as an option for Enterprise plans. The default agent is Helena, whose name the connector carries: Helena by Enrich Labs.